A vending machine operator's engineer has one URL from a new client and a verification function that needs a key set. She is about to guess a path for the keys.

Guessing is unnecessary with workload authorization grants, the JWTs that identify agents in Claude Managed Agents to a token endpoint (in beta, available by request). The client's URL is the customer issuer, and it leads to the keys. Once a grant's `iss` matches a stored customer issuer, discovery takes three steps:

1. Read `/.well-known/openid-configuration` under the customer issuer URL.
2. Check that the document's `issuer` value equals that URL.
3. Fetch the keys from the address in `jwks_uri`.

For an example issuer, the first request goes to:

```
https://identity.anthropic.com/issuers/iss_abcdefghijklmnopqrstuv/.well-known/openid-configuration
```

The grant's `kid` header then identifies which of the fetched keys verifies the signature.